Does adopting one feature that falls outside zero data retention (ZDR) change anything for the ZDR-eligible features you use elsewhere on Claude Platform? For the Messages API beta that stores a conversation server-side for a short time, the answer is no: your use of those other eligible features is unaffected. That beta, message threads (header `message-threads-2026-08-12`), remains ineligible for ZDR on its own account.